Before merging an edit to `REVIEW.md`, the file that gives Claude Code's reviews their project rules, you may want to test the edit. You may also want to know how many of the bugs from your repository's history `/code-review` would find, and which ones. Claude Code covers both questions with one command that you type at the prompt: `/eval-builder`.